A backend engineer hands a cloud-specific client object to the merchant assistant. Two questions follow: whether background work also goes through that object, and why her type checker now reports an error.

When a `client` is passed to `ShoppingAgent` or `MerchantAgent` in the anthropics/commerce-agents repository, every call uses it. That covers the turn loop (`messages.stream`, or `beta.messages.stream` when server-side clearing is on), memory extraction, and the merchant's analysis delegate (`messages.create`). Since all three model fields share this client, `model`, `memory_model` and `analysis_model` must all exist on the platform it targets.

The type error comes from the annotation. Any async client in the `anthropic` package fits, including `AsyncAnthropicVertex` and `AsyncAnthropicFoundry`, but the parameter is annotated `AsyncAnthropic`. A type checker therefore needs a `cast` for the platform client classes.